**Checking that a plugin's files parse**

After writing `.claude-plugin/plugin.json` and the component files of a Claude plugin, an author can confirm that they parse. A clean result is the line `✔ Validation passed`, and a failing one identifies which field needs fixing. The check is part of Claude Code, so Claude Code must be installed. For a plugin folder named `expense-reports`, go to its parent directory and run:

```bash
claude plugin validate ./expense-reports
```